**Solo developer with an individual Claude Console account. What has to happen before I can get an admin key for Claude Code usage reports?**

You need an organization first. An individual Claude Console account can't create an Admin API key, the admin credential used with the Claude Code Analytics API. Open the Organization settings page in the Claude Console, at `platform.claude.com/settings/organization`, and set up an organization there. A company with a Claude Console organization can use the Admin API with that organization, and the Claude Code Analytics API, which returns daily aggregated Claude Code metrics, is one part of the Admin API.